**A host app can block more marketplaces in Claude Code**

On Claude Code v2.1.282 or later, an application that launches Claude Code can extend the set of blocked plugin marketplaces through its parent settings. The `allowManaged*Only` locks don't stand in the way, even when every one of them is enabled. Since blocking can do nothing but restrict further, the host's list is combined with whatever blocklist a managed source defines. The setting is `blockedMarketplaces`.